Someone who wants to recover storage on a Mac with Claude's help can find a plugin for that purpose in the Claude marketplace. Clearing caches, locating large files and offering smart storage recommendations are the methods its listing describes, and the listing adds, "Works in any language." That plugin is Mac Disk Cleaner, and its page is at claude.com/marketplace/plugins/mac-disk-cleaner.